**Copying Anthropic's profile-creation samples when your business resells API access**

Reselling Claude API access changes one detail of setting up a customer for Linked billing (beta) on Claude Platform. A customer's user profile is the record that gets connected to their Claude organization, and Anthropic's sample requests for creating it send no type, which yields an `application` profile. If you paste a sample unchanged as a reseller, you get that default. Add the passthrough type at the moment of creation, using the `access_type` field:

```json
"access_type": "passthrough"
```